**What the HIPAA-ready Claude Enterprise offering includes**

The HIPAA-ready Claude Enterprise offering consists of a Business Associate Agreement (BAA), functionality, and safeguards, all designed to support an organization's HIPAA compliance requirements. It is available on Enterprise plans only. Any organization that will process protected health information (PHI) through Claude needs this offering, together with its BAA.